**I want Claude to stop calling one of my custom tools halfway through an async tools conversation. Do I just delete its definition from the Messages API request?**

Leave the definition in place. Keep it, and withdraw the tool with a `tool_removal` block. That block is part of mid-conversation tool changes, which are in beta. A call already made to the tool still accepts late results (results sent after it was reported as running) once the tool has been withdrawn.

On a model without mid-conversation tool changes, handle it in your replies. Answer any further calls to the tool with a `failed` result that says the tool is no longer available.